An app that calls Claude through a gateway can hit timeouts during long thinking even though it shows no thinking summaries at all. One cause is the loss of the empty stream events that the Claude API emits to hold the stream open during reasoning. In the LiteLLM gateway, the routes that use the OpenAI format drop these events, and `/chat/completions` is one such route.